**A shared limit of 60 write requests per minute**

Sixty requests per minute is what one organization gets across every Plugins API request that creates, changes, or deletes something. A script that sets default installation settings on many marketplaces therefore shares that limit with the organization's other Plugins API writes. Setting such a default is the job of the Claude API's Update Plugin Marketplace endpoint, which counts toward the limit. Claude Enterprise organizations are the only ones with Plugins API access; it excludes Claude Platform (Claude Console) organizations and any with HIPAA readiness enabled.